**I assumed our old Claude Code routines would stay dormant under the unified HIPAA configuration until each person restarts theirs. Is that right?**

No, nobody has to restart them. On a Claude Enterprise plan with the unified HIPAA configuration (the organization setting that lets your Business Associate Agreement with Anthropic cover chat, local Claude Code and Cowork, and several cloud features), existing Claude Code routines start running again by themselves as soon as an Owner turns scheduled tasks on.

Go through the routines before anyone enables that setting, which lives under Organization settings > Capabilities > Remote sessions. Depending on your organization, it may be labeled Routines instead of Scheduled tasks.